# Inheriting a custom verifier: four places to look for stale logic

A team that takes over a self-maintained verifier for the Access Transparency transparency log (beta) can begin its review with these four questions.

**Does it consult the date?** The keys that must sign a newly fetched checkpoint depend on the day of the fetch. The ML-DSA-65 key is left out before February 12, 2027, so code that omits it permanently is wrong from that date if the algorithm is supported. On the switch date of a planned rotation, either ECDSA key may be the right one: require the old or the new, whichever the checkpoint names.

**How does it pair signatures with keys?** The correct match uses two tests. The signature line is named for the organization's origin, `axt.anthropic.com/<organization UUID>`, and its first 4 decoded bytes equal the key's `key_hash`. The bytes that remain are checked with the key's `public_key`.

**Where does a later run get its checkpoint?** It should take the one included in the consistency proof response. For a larger tree, look for an RFC 9162 verification that runs from the saved size and root hash to the new size and root hash.

**Which leaf versions can it rebuild?** A leaf version is a fixed set of event fields, identified by the leaf's first byte. The log can start writing a new version any time after an `axt-verify` release that rebuilds it is published. Custom code needs that version's fields, and the rule for which entries to rebuild, before the log switches. A team that also runs `axt-verify`, Anthropic's own verifier, should install such a release immediately, which is safe because it still rebuilds the earlier versions.